Describing images and tables, converting tables to HTML, recognizing named entities and running generative OCR are all ways of enriching a document that has already been split into structured elements such as paragraphs and tables. They are offered as optional vision-language passes in the configurable pipeline of Unstructured Transform, a plugin found in the Claude marketplace on claude.com.